# Worked example: one vendor thread becomes a log entry and a skill

Priya's team has argued over a vendor in a long email chain, and she needs a record of the decision, the owner of each next step, and the unresolved points. She follows "Thread to decision doc", a Claude Academy use case for Claude Cowork that is listed as taking roughly 10 minutes.

She already keeps a `Decisions/` folder and has given Claude access to it in the Claude desktop app. It contains the email chain and `decision-log.md`, the running log to which Claude adds each new entry. Before starting, she drops in an earlier entry that she likes, so that Claude follows its structure and voice.

She then sends the suggested prompt:

```
Tell me what was actually decided, who owns each next step with the date they committed to, and what's still open or contested. Append it to the decision log: decision, owners, open questions, links back to the source messages. No commentary, just the record.
```

To that she adds "flag anything you're not confident about", which tells her where to begin her review of the draft.

Once the entry is in shape, Priya explains her own rules for the task to Claude, including the entry format and the sign-off rules. She saves the work as a custom skill, which runs the task to her standards from then on:

```
Make what we've done in this task so far into a skill called /decision-log.
```

Her last step is to review the skill and save it, if Claude hasn't saved it already.